The policy-redraft skill in the regulatory-legal plugin of anthropics/claude-for-legal puts "Apply this for me" out of scope. When a user asks for the redraft to be applied to the source policy, the skill has Claude answer: "I don't apply policy changes — that's the policy owner's action after review and approval. I produce the proposal. When it's been reviewed and approved, tell me and I'll update the gap tracker."